**Automating a Cloud Run deployment of Claude apps gateway**

Teams that would rather not type each `gcloud` command to stand up Claude apps gateway on Cloud Run have two ready-made routes: `setup.sh`, which is idempotent and goes from API enablement to the first deploy, and a `terraform/` version of that deployment. The automation targets Cloud Run only, but a GKE deployment can still reuse the `gateway.yaml.example` config and the distroless-image `Dockerfile`. Anthropic offers them as examples to inspect and adjust, without production support. All of them are on GitHub in `anthropics/claude-code`, under `examples/gateway/gcp`.